Trying a handful of prompts manually gives only a rough sense of whether an Agent Skill activates correctly after its `description` in `SKILL.md` has been optimized. For stronger evidence, write between 5 and 10 queries that have not been used before. Some should be prompts that ought to trigger the skill, and others prompts that ought not to. Feed this set to the same eval script that measured trigger rates during optimization, and the result is a final test on fresh queries.